**How an agent update treats `tools` on Amazon Bedrock**

The `tools` field (`Tools` in C# and Go) of an agent is replaced by an agent update in Claude Managed Agents on Amazon Bedrock (beta). The update request therefore has to carry everything in `tools` that should remain. This includes the per-tool entries in each toolset's `configs` (`Configs` in C# and Go). If one of those entries disables a tool and the update omits it, the tool can become enabled. The risk applies to updates made only to change a permission policy, such as a switch to `{"type": "always_ask"}`.